**I'm drafting an internal runbook for Claude user profiles, and our teams use different clouds. Which steps need a per-cloud version?**

Three of them, because the cloud platform decides each one:

1. Which organization holds the user profiles.
2. What you must link to that organization first, such as accounts or projects.
3. Where each request carries the user profile's ID, which attributes the request to an end customer.

The two AWS options show how far the answers diverge. For Amazon Bedrock, you create profiles in a Claude API organization (or on Claude Platform on AWS), link each AWS account that sends IDs, and put the ID in the request body. On Claude Platform on AWS, profiles created in your own organization there need no linking, and the ID travels in the `anthropic-user-profile-id` header.